Priya teaches high school biology and uses Claude on the Pro plan to draft quick quizzes. In early November 2026 she opened Claude Desktop, looked through the list of models where she normally picked Claude Haiku 4.5, and could not find it. She checked Claude Mobile on her phone and saw the same gap.

Nothing was wrong with her account. On October 29, 2026, Anthropic took Claude Haiku 4.5 out of the model selector, the menu for choosing which model replies. The removal covered chat, Claude Cowork, and Claude Design on the Free, Pro, and Max plans, and it included Claude Desktop and Claude Mobile. Claude Haiku 5.5 replaced it, so Priya can choose that model for her quizzes. Haiku 4.5 stayed available in Claude Code, on Team and Enterprise plans, and on Claude Platform (API).